**Q: I've set `ANTHROPIC_BASE_URL` for our LLM gateway. How do I make local Claude Code sessions on managed machines stay on it?**

Set two things in the managed settings file: `allowedProviders` as `["customEndpoint"]`, and the gateway's `ANTHROPIC_BASE_URL` in the file's `env` block. The URL below is a placeholder.

```json
{
  "allowedProviders": ["customEndpoint"],
  "env": {
    "ANTHROPIC_BASE_URL": "https://gateway.example.com"
  }
}
```

Claude Code then sends a local session's model requests to that URL or refuses the session. This requires Claude Code v2.1.285 or later.

Some traffic can still go directly to Anthropic, for example cloud sessions (with a claude.ai login), voice dictation audio (with a claude.ai login and no gateway credential), and version checks and telemetry (unless nonessential traffic is turned off). With `"anthropic"` omitted, a Cowork session running directly on the user's machine is refused when Desktop is signed in to claude.ai.